`thinking` is the optional Claude Messages API parameter that configures Claude's thinking, and its `type` has four values. With `"adaptive"`, Claude decides when and how much to think. `"enabled"` is manual extended thinking. The other two are `"disabled"` and `"between_tools"`. Support varies: the model determines which types are accepted and what happens when `thinking` is omitted.

```json
{"thinking": {"type": "adaptive"}}
```